**Q: Claude's Microsoft 365 connector mentions a "work or school account." What counts as one, and what do I get by connecting it?**

A work or school account is a Microsoft account that your company or school gives you. It is tied to your organization's Microsoft Entra tenant. Connecting it through the Microsoft 365 connector gives Claude access to four services: SharePoint, OneDrive, Outlook, and Teams. SharePoint and Teams come only with this account type. If you can't tell whether your account qualifies, check with your IT administrator. An admin also has to finish setup before anyone in the organization can connect, including a one-time consent from a Microsoft Entra Global Administrator.